`/respond` is the Legal plugin's command for creating templated responses to common inquiries, such as data subject requests and discovery holds. The Claude marketplace listing for Legal also describes a `legal-response` skill, which generates a response to a common legal inquiry from configured templates. That skill has built-in escalation checks for situations that shouldn't get a templated reply. Licensed attorneys should review the output.